A game studio connects Claude to its build tracker and runs the link in three places: one cluster deployed with Helm, one managed with Kustomize, and a Docker Compose host. The engineer removing one of them wants to know how the commands translate to each setup.

The removal steps for a Claude Enterprise MCP tunnel install follow a few conventions unless a step says otherwise. Helm commands use `values.yaml` and the name `mcp-tunnel`. Docker Compose commands run in that install's deployment directory. Argo CD and `kubectl apply`, which includes Kustomize, follow the Helm instructions wherever the tool has none of its own.

If the studio gave an install another install name, that name replaces `mcp-tunnel` in each step and command for that install. For an install named `builds-tunnel`, `kubectl -n mcp-tunnel get pods` becomes:

```bash
kubectl -n builds-tunnel get pods
```